**Checking Claude Code network settings before the first request**

After configuring a custom CA certificate or a client certificate for mutual TLS, you can see whether Claude Code loaded it without waiting for a request to fail. The evidence is in a debug log file, not on screen. By default that file is named after the session and sits at `~/.claude/debug/<session-id>.txt`, and `--debug-file <path>` redirects it somewhere you pick. Turn the logging on at launch with the debug flag:

```bash
claude --debug
```